**Q: Two things on the Claude Agent SDK: can I save the full transcript before it gets summarized, and can I force the summary myself?**

Both are possible. Summarizing older history is called compaction, and the `PreCompact` hook, a callback that fires before compaction occurs, lets you run your own logic first. Archiving the full transcript is a typical use. The hook receives a `trigger` field set to either `manual` or `auto`, which tells you how the compaction was started.

To compact on demand, send `/compact` as a prompt string. A command sent this way is an ordinary SDK input.